**Full model list for `thinking.type: "enabled"`, Claude API**

*Need every supported model and its status. First-party API only.*

Five models support extended thinking (a token budget for reasoning, set per request) through the Messages API on the Claude API:

| Status | Models |
| --- | --- |
| Available | Claude Mythos Preview, Claude Opus 4.5, Claude Haiku 4.5 |
| Deprecated | Claude Opus 4.6, Claude Sonnet 4.6 |

Claude 4.7 and later models are absent because they reject the setting with a 400 error. Keep in mind that extended thinking as a whole is a legacy feature and adaptive thinking is the recommended alternative. A budget makes sense when a model rejects adaptive thinking, or while you maintain older code awaiting migration.